A developer building a recipe-planning assistant on the Claude API has been chatting with Claude Sonnet 5 on claude.ai to try out ideas. She wants to know what standing instructions the model receives in that setting, and so far she has been guessing at them from the replies.

Guessing is unnecessary, because Anthropic publishes those instructions. The system prompt that Claude Sonnet 5 uses on claude.ai and in the Claude apps appears in the Claude Platform release notes at https://platform.claude.com/docs/en/release-notes/system-prompts/claude-sonnet-5. She can open that address and read the text directly. The page is specific to Claude Sonnet 5 (API model ID `claude-sonnet-5`), and the prompt it shows is the one used on claude.ai and the Claude apps.